After reordering his test tasks, a developer building a coding agent notices that the scores have changed, and one task now passes only when it runs after another.

Anthropic's eval-audit-and-sweep skill, written for the "Picking the Right Model" workshop, treats this as a question of isolation. Its audit checklist tells Claude to read the setup and teardown code and to check that each trial, meaning each run of a task, starts from a fresh environment. No files, database rows, git history, environment variables or cached results should remain from a previous trial or a previous task.

The checklist gives three reasons. Shared state lets one task's side effects leak into another task's score. It lets an agent read hints left behind by an earlier run. It also makes results depend on execution order, which is the symptom this developer is seeing.